**Q: Our app summarizes uploaded research reports. It counts tokens first and sends a report to Claude only if it's under 200,000. We're switching the requests to a newer model. Do I just change the model in the send call?**

Change it in the counting call too. In the Claude API, `client.messages.count_tokens()` names a model, and its result is right only for that model, because models don't all split text into tokens the same way. A report that was under your 200,000-token limit on the old model can be over it on the new one. Count each request again with the new model, so both Python calls match, as here with Claude Opus 5.5:

```python
count = client.messages.count_tokens(model="claude-opus-5-5", messages=messages)
response = client.messages.create(
    model="claude-opus-5-5", max_tokens=4096, messages=messages
)
```